Someone using Claude as an individual who wants it to search biomedical research articles and clinical studies can enable that from the settings. The place to go is Settings > Connectors, where an entry named "PubMed" can be found. Clicking "Connect" for that entry sets up the PubMed connector, which ties Claude to the U.S. National Library of Medicine's PubMed database.